The maintainer of a hospital scheduling system is uneasy about any tool that might rewrite production code on its own. She would welcome suggested fixes, but nothing should change until she has read it. The Claude Security plugin for Claude Code, announced by Anthropic in beta on Jul 22, 2026, fits that preference. Besides finding and verifying vulnerabilities, it can draft fixes as patch files. A patch file is a record of proposed code changes that can be applied later. The user reviews each patch and applies it themselves. She can read the proposed change, decide whether it is right for her code, and apply it only once she is satisfied with it.